**The "This account isn't permitted from this network" page in Claude for Government**

"This account isn't permitted from this network" is the title of the refusal page that Claude for Government shows under a tenant restriction. A tenant restriction is an allowlist of tenant IDs that an agency's network proxy injects into requests through the `Anthropic-Allowed-Tenant-Ids` header. The page appears when a user tries to sign in to a tenant that is missing from that list. It advises the user to sign in with an authorized account or to contact their IT administrator.